The Admin API sign-out request for Claude Enterprise (claude.ai) organizations signed a member out of Claude everywhere, and it did not remove that member. Added in beta on November 5, 2026, it was used with a beta header. The member stayed in the organization and could sign in again. The request also had limits, since some things were not ended by it.